To work out how close a Claude Enterprise organization is to its MCP tunnel maximum, count the tunnels that aren't archived and ignore the archived ones. Remember to include unarchived research preview tunnels in claude.ai, each of which takes one place. An organization with twelve tunnels, five of them archived, stands at seven. When the total gets to ten, claude.ai shows "Limit of 10 tunnels reached".